A sports news service sends each match-recap request with a list of backup models attached. The list was assembled long ago for a different main model. After the developer changed the main model to Claude Opus 5.6 and left the backups alone, requests started returning 400 errors.

That list is the `fallbacks` field (`Fallbacks` in the C# and Go SDKs), part of the fallback models feature, which is in beta. In a Messages API request to `claude-opus-5-6`, the list must name only permitted fallback models. A request that names any other model can return a 400 error, regardless of which model the code is migrating from.

The developer should check each entry against the fallback models permitted for Claude Opus 5.6 and remove or replace the rest. Teams coming from Claude Sonnet 5.6 should replace any Sonnet model named as a fallback.